Requests for an end customer without Enterprise Frontier Safeguards (EFS) can be refused by Anthropic because the customer's user profile isn't approved. Talking to the Anthropic account team ahead of sending any such traffic is how a platform learns the way to serve these customers. The condition that makes the refusal possible is Access Transparency being on, either in the workspace without EFS or across the entire organization.